**Processing a PDF ten pages at a time**

To manage memory, the pdf skill reference of Anthropic's claude-agent-sdk-demos research agent handles a PDF in chunks, 10 pages each by default. With `reader` as a `PdfReader` and `total_pages` as `len(reader.pages)`, the loop below creates a fresh writer per chunk and saves numbered files starting at `chunk_0.pdf`. Capping the end index keeps a short final chunk within the document.

```python
for start_idx in range(0, total_pages, chunk_size):
    end_idx = min(start_idx + chunk_size, total_pages)
    writer = PdfWriter()
    for i in range(start_idx, end_idx):
        writer.add_page(reader.pages[i])
    with open(f"chunk_{start_idx//chunk_size}.pdf", "wb") as output:
        writer.write(output)
```

This loop is the core of the function `process_large_pdf(pdf_path, chunk_size=10)`.